**Got a 400 when canceling a Message Batch. Where's the actual reason, and which codes should I handle?**

Read `error.details.error_code` in the response body. The Claude API's Cancel a Message Batch endpoint, `POST /v1/messages/batches/{message_batch_id}/cancel`, has two specific error codes that appear as the value of that field:

- `claude_code_key_creator_not_member`, with HTTP status 400
- `organization_on_hold`, with HTTP status 400

Since the two share status 400, the status code alone cannot tell them apart, and your handler needs to branch on the `error_code` value. These are not the only failures to plan for: like any Claude API method, the cancel endpoint can also return the API's general HTTP errors.